Running on a person's own computer shapes two rules for Agent Skills, the packaged instructions and resources that extend Claude. Network access is full, equal to what other programs on that machine have. Package installs should stay local, since a global install could interfere with the machine and is discouraged for that reason. This pairing of full network access and local-only installation describes Skills in Claude Code.